A robotics company uses Claude Platform on AWS and runs its Claude Managed Agents sessions on self-hosted environments. Its build-troubleshooting agent rediscovers the same firmware workaround every morning, and an engineer wants it to retain such lessons from one run to the next.

Memory stores are the Managed Agents feature for this. They are in beta and let an agent carry prior mistakes and project conventions across sessions. One platform limit stands in the way: on Claude Platform on AWS, sessions on self-hosted environments can't attach memory stores.

The feature itself is available on Claude Platform on AWS, so the restriction concerns where the session runs. To attach a store, the engineer needs sessions that aren't on a self-hosted environment. Memory store calls on this platform use the beta header `agent-memory-2026-07-22`, and attaching a store to a session uses `managed-agents-2026-04-01`.